A developer at a property management company wants to test her offboarding code without removing real colleagues. She plans to fake the server's reply and needs a realistic sample of what comes back after a person is taken out of the organization.

Her code calls the Claude API's Remove User endpoint, `DELETE /v1/organizations/users/{user_id}`. An example of its 200 response is:

```json
{
  "id": "user_01WxYzAbCdEfGhJkMnPqRsTu",
  "type": "user_deleted",
  "user_id": "user_01WxYzAbCdEfGhJkMnPqRsTu"
}
```

The `id` and `user_id` fields carry the same User ID, so her fake reply should keep them identical. For Users, `type` is always `"user_deleted"`. The code under test should read `user_id`, because `id` is deprecated in the Remove User response.